# Known limits of Inference hooks

Inference hooks let a Claude Enterprise organization's AI security server allow or deny governed traffic before Claude acts on it. These five boundaries should shape any design built on the feature.

**Final responses are not checked.** The `prompt` event fires once for each governed inference request before inference begins, and a returning tool result is checked before Claude uses it. The response Claude finally sends to the application is not hooked today.

**Tool call verdicts are collective.** The `tool_call` event exists only with **Validate tool calls** on. It fires before any call in the response runs, and the one verdict applies to all of that response's calls.

**File coverage is partial.** File checks are in beta. They run on Anthropic's servers and fire `file` before a covered file is stored, but only some uploads on claude.ai are covered. Unless an Owner turns on **Send file content**, the server sees a file's metadata and sensitivity labels and not the whole file.

**Inspection pauses when the breaker trips.** Sustained failures attributable to the server trip a circuit breaker, and Anthropic ceases to contact the server. Every request then follows the organization's failure handling setting, which either blocks it or lets it through uninspected. The breaker can reset automatically once verdicts come back from the server.

**The hook system is not a transcript archive.** It retains the hook configuration and activity metadata such as verdicts, timestamps and request identifiers, and it keeps no copy of its own of prompt or response content. Storage of prompts and responses belongs to the Claude product in use, under that product's data retention rules, whether or not hooks are on.